**Paging the on-call engineer for an unchanged Safety Case**

*Q: It's 6 p.m. and I submitted our response at lunch. The case is still marked open, so should I wake up whoever owns our bucket config?*

There's no need yet. With Enterprise Frontier Safeguards (beta), Anthropic looks for response files in the `review-responses/` prefix of your Case bucket on a schedule, so allow a day. A response file is the JSON that reports what your team found for a Safety Case, Anthropic's request to investigate a set of messages. Six hours in, `status.type` equal to `open` can simply mean that the check hasn't read your file. Look again around lunchtime tomorrow. If the Safety Case is still `open` a day after you wrote the file, check it against the validity rules and replace it.